**Keeping concurrent requests on separate MCP server instances**

Concurrent requests to the MCP Apps example server, a TypeScript Model Context Protocol server exposing a `get-time` tool, never share one server object. Each request gets its own `McpServer` from `@modelcontextprotocol/server`, with the tool and the UI resource registered on it. This works because construction and registration happen inside a function that runs once for every request. The function is named `createServer`, and it is handed, uncalled, to `createMcpHandler`:

```typescript
createMcpHandler(createServer)
```